A meeting-captioning product has two parts on Claude Models on Google Cloud (Anthropic managed): direct Messages API calls that tidy the transcript, and a Managed Agents agent that drafts follow-ups. Users say both feel sluggish, and the developer would like one model choice that speeds up each.

Fast mode is the feature, and its coverage differs between the two surfaces. In Messages API requests on this platform it is available for Claude Opus 5.5, Claude Fable 5.2 and Claude Mythos 5.2. In Managed Agents here, only Claude Opus 5.5 has it, which makes that model the one that serves both parts.

With Claude Opus 5.5, a plain Messages request takes one extra field and no `fast-mode-2026-02-01` beta flag:

```json
{
  "speed": "fast"
}
```